**Variant v2 never ran on one of my hillclimb cases. I figured I'd just omit `results` for that row. OK?**

Keep `results`, because it is required. In the hillclimb state schema (v2), an `Example` (one row of the eval set in `state.json`) has three required fields: `id` and `prompt`, both strings, and `results`, a map of the form `{ [variant_id]: RepResult[] }`. Each `RepResult` records one run of that case.

The array for a given variant may be empty, so the missing run can be written like this:

```json
{
  "id": "case-017",
  "prompt": "Convert this recipe to metric units.",
  "results": {
    "baseline": [{ "scores": { "correct": 1 } }],
    "v2": []
  }
}
```

The baseline keeps its rep, and `v2` has an empty list.